# What Claude Science is

Claude Science is a set of tools for scientific research that is added to Claude. After it has been turned on, it is available in chat on the web, on desktop and on mobile.

The work is shared between a researcher and Claude. The researcher points Claude at raw data and guides the analysis. Claude cleans the data, writes the code, runs it, and produces the figures for the paper.

## Choosing the next experiment

When results come in, the researcher can talk them through with Claude to settle what to test next. Claude consults papers and scientific databases and proposes hypotheses, which the researcher then refines, and the two design the experiments together. Reviewing the literature and drafting the manuscript are also tasks that Claude can take on.

## Computing where the data is

Large jobs can run in the place where the data already is. Claude can work on the researcher's lab machine or cluster, and it can run AlphaFold2, Boltz-2 and other models on the researcher's GPUs.

## Availability

Claude Science is in beta, and it requires one of five plans: Pro, Max, Ultra, Team or Enterprise. Having an eligible plan doesn't guarantee access for an organization. Some Enterprise organizations can't get Claude Science yet, and neither can organizations whose data and compliance configuration isn't supported yet. An organization with zero data retention for Claude Code can't use Claude Science in chat.